**Managing agent memories from Rust, Java, PHP or a terminal**

Adding, editing and fetching memories in a Claude Managed Agents memory store (beta) uses the verbs create, update and retrieve in each of these four environments, and only the path to the verb changes. Rust chains snake-case methods, as in `client.beta().memory_stores().memories().update()`. Java chains camel-case methods, as in `client.beta().memoryStores().memories().create()`. PHP uses arrows, as in `$client->beta->memoryStores->memories->retrieve()`. From a shell, the `ant` CLI offers `ant beta:memory-stores:memories create`, `ant beta:memory-stores:memories update` and `ant beta:memory-stores:memories retrieve`.